With five minutes left at the end of class, a seventh-grade math teacher wonders how many questions to ask and whether they should be multiple choice.

Anthropic's `k12-check-for-understanding` skill has Claude write 1–3 items, on the principle that "one that discriminates beats three that don't." The format follows the rigor of the standard. For a conceptual standard, an item may be multiple choice, multiple select or constructed response (CR, where the student writes an answer), whichever reveals the understanding rather than the computation. For a procedural standard, CR is primary and at most one item is multiple choice. For an application standard, items are CR, with the student's approach and reasoning visible.

If the teacher's standard is procedural, a three-item check built under these rules would therefore contain no more than one multiple-choice question.